# Questions about a Claude Tag credential's life, from link to removal

Claude Tag connectors give Claude its own credential for a tool it uses from Slack. These answers are for admins with the **Owner** role or the **Claude Tag Admin** permission.

**Can I cancel a setup link before it's used?**
Yes. A setup link lets a teammate submit a credential without passing the secret to you. The **⋮** menu on an unused link's row has **Revoke link**. Until the link expires, that menu also has **Copy link for another admin**.

**My teammate submitted the credential. Is it live?**
Not until you approve it. Open the **Requests** tab in claude.ai admin settings, found under **Notifications** or the bell at the top, or under **Home** in Enterprise organizations that have **Home**. Click **Review** on the **Approval needed** row, then **Approve** or **Reject**.

**Where do I change or rotate a credential?**
Find its row in the **Access from** table on the connector's page and open the **⋮** menu. **Edit** changes it. **Rotate secret** appears only for credential types that support rotation.

**Why is Remove credential missing from a row?**
Check the **Set by** column. **Here** marks a credential added directly, and its menu includes **Remove credential**. A bundle's name there means that a bundle, a group of access on the **Bundles** tab, holds the credential, and you remove it on that bundle's page.

**How do I retire the service entirely?**
Select **Remove connector** from the menu at the top of the connector's page, which removes the connector with all its credentials. Any of its credentials that a bundle holds must be deleted on the bundle's page beforehand.